**Two ways past a call that auto mode couldn't check**

Claude may report in Claude Code that auto mode was unable to check a call because a hook or mod altered input after the server's review. One remedy is approving the call yourself in Manual mode. The other is stopping the change by disabling the responsible hook or mod, or having your administrator do so. The culprit may have modified this call or an earlier one in that response. Afterward, tell Claude to retry. To track the cause down, run `/hooks` for hooks and, in a terminal session, `/plugin` for active mods.